Computing a ratio and resolving a fiscal period are examples of operations in financial analysis that must be provably correct. To cover all such operations, one startup gave Claude deterministic execution environments to invoke. Precise definitions and formulas for financial concepts come from a proprietary ontology that is customizable per use, and the data sources open to each user are governed by security and access controls applied at each step. The startup that built these components is Kepler, maker of the Kepler Finance research platform.